**Q: I added `cache_control` to my Claude API request and my very first call shows zero cache reads. Did I break something?**

Zero reads on that first call is expected. With prompt caching, the first request carrying `cache_control` only creates the cache, and later requests read from it. The Claude Cookbook's multi-turn example (August 14, 2024, claude-sonnet-4-5, Python SDK) behaved the same way: turn 1 read 0 tokens from the cache, wrote 187,360 tokens to it, and reported 0.0% of the input prompt as cached. Look at the write count on the first response, then send a follow-up request and look at the read count:

```python
print(getattr(response.usage, "cache_creation_input_tokens", "---"))  # cache write
print(getattr(response.usage, "cache_read_input_tokens", "---"))      # cache read
```